**Can I force a tool call, or prefill the start of Claude's reply, and still get thinking?**

No. Both techniques conflict with thinking on the Claude API. Thinking is the reasoning Claude does before it responds. A forced tool call requires Claude to call a tool, and a prefill supplies the opening of Claude's response for it. With either in the request, one of two things happens: thinking is skipped, or the API returns an error.

So if a request that combines these comes back without a thinking block, or gets rejected, check for a forced tool call or a prefill. Remove it from requests where you want Claude to reason first.